Availability of Agent Skills spans every Claude model. Agent Skills package instructions, metadata and optional resources that Claude applies automatically when relevant. Three platforms give the feature Available status in the Messages API and in Managed Agents alike, each for all models:

- Claude API
- Claude Platform on AWS
- Claude Models on Google Cloud (Anthropic managed)